**A day after EFS access and still no key control**

One day after gaining access to Enterprise Frontier Safeguards (EFS) is the point at which a platform should escalate a particular Claude Console gap to its Anthropic account team or to support. Before escalating, open the **Data retention** page and confirm that **Organization** is the selection, then verify that your role is Organization Admin. These steps apply when the **Encryption keys** control doesn't appear.